Delta shedding is why a preview in Claude Managed Agents event deltas (beta) may stop short of the full reply: under load, some `event_delta` text fragments might not be sent. What a client has collected is still the correct beginning of the text. Concatenated in arrival order for each `(event_id, index)`, the fragments form a prefix of `content[index].text` in the buffered event. Because a prefix can be incomplete, the client throws the preview away and renders the buffered `agent.message` content once it arrives.